**Second visit, same button: finding the right account**

Someone who signed up last month clicks your Claude sign-in button again, and your back end has to find their record. Searching by email address is the wrong first step. In Sign in with Claude, a Beta Service whose endpoints, parameters and behavior may still change, the identifier for this search comes from the validated ID token that Anthropic signs. If an account already stores that identifier, open your own application session for the user. The claim that carries the identifier is `sub`.